**Git refuses to touch a checkout owned by another user**

Jonas builds container images for a fintech startup. In his image, the checkout directories belong to one user account while the process that runs Claude's sessions runs as another, and git refuses to operate on the repositories.

That process is a Claude Code self-hosted runner, which executes cloud sessions inside your network (public beta on Team and Enterprise plans). When checkout directories are owned by a different uid than the runner process, git won't work on them. The fix is git's `safe.directory` setting, added system-wide in the Dockerfile:

```dockerfile
RUN git config --system --add safe.directory '*'
```

Jonas adds the line and rebuilds the runner image so git can operate on those directories.